**Why vector and BM25 results cannot just be concatenated**

Appending a BM25 lexical result list to a vector-based semantic result list gives no fair ordering, since the two methods score text chunks on different systems. A RAG (retrieval-augmented generation) pipeline that runs both searches therefore needs a step that normalizes the rankings and combines them. The Building with the Claude API course on Claude Academy fills that step with a method that works from each chunk's rank in each list, called reciprocal rank fusion.